Claude's GitHub integration is a connector that links GitHub repositories directly to Claude. Its job is to give Claude comprehensive context on a codebase, so that Claude can better understand the code and assist with software development tasks. Repositories are added by selecting them from a list. This works in two places: inside a single chat, or inside a Claude project, where the selected content becomes part of the project knowledge.